Ahmed builds a fare comparison widget on top of a flight search tool. His code digs prices out of a text string in each reply, and he has noticed that the same data seems to arrive twice.

The repetition is deliberate in the Model Context Protocol (MCP), version 2026-07-28. In the result of `tools/call`, the method that executes a tool, the `structuredContent` field conforms to the tool's `outputSchema`, the JSON Schema describing its output. For backwards compatibility, the result also includes the serialized JSON as a text item in `content`. An excerpt:

```json
"content": [
  {
    "type": "text",
    "text": "{\"flights\":[{\"flightNumber\":\"EX101\",\"priceUsd\":640}]}"
  }
],
"structuredContent": {
  "flights": [{ "flightNumber": "EX101", "priceUsd": 640 }]
}
```

Ahmed can read `flightNumber` and `priceUsd` straight from `structuredContent` and stop parsing the string. Someone writing the server side would fill in both fields as shown.